**Telling an organization block from a bad git address**

Adding a plugin marketplace (a plugin catalog) or installing a plugin from a git address in Claude Code can be refused for separate reasons, and the wording shows which one applies. If the address itself failed Claude Code's check, the message contains `Invalid git URL` and names what to rewrite. If your organization's settings are the cause, the refusal instead says `is blocked by enterprise policy`.